**Q: Writing an internal summary of Claude's Access Transparency. May I say "no events means the prompts were never analyzed"?**

That sentence claims too much. The `anthropic_access` events that Access Transparency writes to the Compliance API Activity Feed record human access only. Anthropic's automated safety systems and classifiers keep processing your content as part of normal operation, and none of that work produces an `anthropic_access` event. An accurate version would read: "No events means no person at Anthropic has viewed our covered content." Covered content is prompt and response content from the Claude Messages API or Claude Code sessions on eligible surfaces. Events can also take up to 2 business days to arrive, so silence about the most recent days is not yet final.